**Q: Inherited an old Zoom app on classic scopes. What access levels exist and who has to hold what role?**

Classic scopes, Zoom's legacy OAuth scopes for previously created apps, come in three levels according to the Zoom plugin's zoom-oauth skill. User-level scopes give access to an individual user's data. Admin-level scopes give account-wide access and require the admin role. Master-level scopes are meant for master-sub account setups, and they require the account owner. So a role requirement is attached to the two higher levels: admin for account-wide access, owner for master-level access. The skill points to https://developers.zoom.us/docs/integrations/oauth-scopes/ for the full list of classic scopes.